Suppose a release-blocking correctness or interoperability defect, or a critical security vulnerability, turns up in the Model Context Protocol (MCP) specification during hard freeze, the last month before release. Nobody needs to write a new proposal (SEP), find a sponsor, or present at a meeting. An ordinary pull request describes the defect, explains why the next release is too late, gives the smallest change that resolves it, and states how SDKs and release artifacts are affected. The primary release manager coordinates the work and checks it against the hard-freeze criteria. Such a change is called a critical fix.